After a federation rule is created through the Claude API, the response shows the service account by name as well as by ID:

```json
"target": {
  "service_account_id": "svac_01SDCCSbTxrXDpWc1phhtcfK",
  "type": "service_account",
  "service_account_name": "service_account_name"
}
```

A request identifies the account with just an `svac_` ID in `service_account_id` and the value `service_account` in `type`. Check `type` before reading the remaining fields of a returned rule. Both shapes belong to the `target` object of the beta Create Federation Rule endpoint, `POST /v1/organizations/federation_rules`.